**Q: We assemble Messages API requests ourselves. What should we audit so Claude Fable 5.2 doesn't reject our thinking blocks?**

Claude Fable 5.2 and Claude Mythos 5.2 return a 400 error when a request fails the prefix check, which detects changes to anything preceding a thinking block. Verify these points in your code:

- `system` and `tools` stay identical from the first request of a conversation to the last.
- `messages` only grows. No earlier message is ever modified, moved, or deleted.
- Each assistant turn goes back exactly as the API returned it, with all of its blocks in their original order.

If any of these isn't true, test your code before you switch models, whether you're coming from Claude Fable 5.1 or Claude Mythos 5.1.